# Design note: keeping long tool output in the conversation

**Context.** A custom tool written with the Python Agent SDK returns long text reports. Claude Code can save a tool's text result to a file, and the team wants these reports to stay inline in the conversation.

**Decision.** Set `maxResultSizeChars` on the tool's annotations. The value is an `int` (default `None`) giving the number of characters up to which Claude Code keeps the text result inline, and the ceiling is 500,000.

```python
from claude_agent_sdk import tool, ToolAnnotations
from typing import Any

hints = ToolAnnotations(readOnlyHint=True, maxResultSizeChars=200_000)


@tool("report", "Return a long text report", {"topic": str}, annotations=hints)
async def report(args: dict[str, Any]) -> dict[str, Any]:
    return {"content": [{"type": "text", "text": f"Report on {args['topic']}"}]}
```

**Why import from `claude_agent_sdk`.** The Agent SDK takes either its own `ToolAnnotations` or the MCP SDK's `mcp.types.ToolAnnotations`. The Agent SDK's class extends the MCP one, and `maxResultSizeChars` is the field it contributes.

**Scope.** The limit covers text results. A result that contains images is not affected by it.

**Version support.** `maxResultSizeChars` is a typed field starting with Python Agent SDK 0.2.140. Installations on 0.1.55 through 0.2.139 can still supply it as a keyword argument.

**Tests that inspect the annotations.** `hints.maxResultSizeChars` can be read whether `mcp` 1.x or `mcp` 2.x is installed. The read-only hint is different: a test reads `hints.readOnlyHint` under `mcp` 1.x and `hints.read_only_hint` under `mcp` 2.x, so that assertion has to follow the `mcp` version in the environment.